Baseline repeats are runs of a Claude app's unchanged configuration through its eval, made before round 1 of a cost-reduction search. They do two jobs. Their results set the noise bar, the size a delta must reach to be believed. Their transcripts also feed the round-0 diagnostic of the model×effort walk, the step that compares combinations of model and effort level. While measuring the bar, read two figures out of those transcripts: output-token share and turns per task.